**MakeBox for Pinterest: an overview**

MakeBox for Pinterest is a plugin in the Claude marketplace for working with Pinterest from inside a Claude conversation. A Pin is a single post on Pinterest, and the plugin creates, publishes and schedules three kinds: image Pins, carousel Pins and video Pins. Pins come with SEO titles, descriptions and alt text. The listing states the plugin's basic rule in four words: "You approve every Pin."

Pin creation is only part of the plugin's scope. It also covers Pinterest boards and their sections, a content calendar, analytics and trends, and a visual workspace in the chat.

The package includes one connector, named Makebox Pinterest, which connects to pin.makebox.ai. Seven named components come with it:

- `connect-pinterest`
- `create-pin`
- `manage-boards`
- `pinterest-insights`
- `pinterest-workspace`
- `plan-pin-schedule`
- `makebox-pinterest-manager`

The first six each handle one area of work. The seventh, `makebox-pinterest-manager`, spans several. It is described as a Pinterest content manager for the user's own accounts. It writes Pins from real facts, plans calendars, publishes and schedules each approved Pin, organizes boards and reads analytics. Its description repeats the approval condition, since the Pins that it publishes and schedules are the ones the user has approved.